UST IntelliOps is the telecom offering of UST, a global digital transformation company that builds and runs technology for clients. The UST case study on claude.com says IntelliOps uses Claude for two tasks. One is predicting cellular network failures. The other is cutting alert noise for operations teams. As in its other industries, UST pairs Claude here with human approval steps and audit controls.